**Q: Can Claude Science reach my lab's Mac over SSH, and how much can it actually do once it's in?**

Claude Science, which you turn on in Claude, connects over SSH to Linux machines and to Apple silicon Macs, so check that your lab's Mac has an Apple silicon chip.

Once connected, Claude can run shell commands as you, and those commands have no sandbox (the isolation layer that limits which files and sites code can reach). Whatever your account can do on that machine, Claude can do as well, and that includes changing and deleting files. If the chat is in **Auto** mode, Claude won't ask for your permission before each command. An automated safety check reviews the command first instead.